A product manager is asked in a meeting why the team picked one vendor over another months ago. The reasoning was worked out in earlier Cowork sessions, but he no longer remembers it and needs an explanation for the next meeting.

If those sessions were run with the Cowork Memory plugin, its `knowledge-agent` skill is the one suited to his question. The skill answers questions using accumulated project memory as a knowledge base, which means it treats what has built up across sessions as the reference material for its answers. It is intended for questions such as "why did we choose X", "what's our approach to Y", "what do we know about Z" and "explain how our auth works". The manager's question fits the first pattern, so he asks why the team chose that vendor.